ChatPlace's MCP connector lets Claude act directly inside Instagram. MCP, the Model Context Protocol, links Claude to outside tools and services. With the connector, a creator can ask Claude to research their audience, build an automation or analyze content performance. The actions execute on the creator's live Instagram account, according to Anthropic's case study of ChatPlace, an AI growth platform for content creators.